Two partners in a dog grooming salon disagree. Their appointment data could reach Claude in more than one way, and each favors a different route. They want a basis for deciding.

When several build paths would work, the build-connector skill in Anthropic's Small Business plugin gives Claude five priorities, each with a reason:

- **Fewest moving parts:** every component is something that can break unmonitored.
- **Nothing to maintain:** the owner cannot debug it and will not pay someone to.
- **Fails loudly:** silent failure is worse than no connector.
- **Read-only where possible:** narrower access means smaller consequences.
- **No per-task cost:** unless the owner has agreed to it.

The last priority bears on Zapier, which bills per task. If one partner's route depends on it, the skill also has Claude state the cost before building.